An ingress/egress graph, in the claude-tag-oncall plugin's charts reference, shows traffic in versus out at a boundary such as a cluster edge or a load balancer. Inbound and outbound traffic share one panel and the same units, either bytes/s or requests/s, so that asymmetry is visible. When several boundaries are involved, each boundary gets its own panel.